**`TaskCreate` in the TypeScript Agent SDK**

`TaskCreate` creates a single task and returns the ID assigned to it. Two strings are required, `subject` and `description`. The `activeForm` string and the `metadata` record are optional.

```typescript
type TaskCreateInput = {
  subject: string;
  description: string;
  activeForm?: string;
  metadata?: Record<string, unknown>;
};
```

From SDK v0.3.268, the tool is available by default only on Claude Opus 4.7, Claude Sonnet 4.6, Claude Haiku 4.5 and earlier models; others need an opt-in. Setting `CLAUDE_CODE_ENABLE_TASKS=0` replaces the Task tools with `TodoWrite`.